**Can Claude remember how I like competitor audits done?**

*I spent a while explaining our severity levels during a heuristic audit in Claude Cowork, and I really don't want to repeat all that next month.*

Save the task as a skill of your own. First tell Claude your rules for the job, such as your severity scale and your steal/avoid framing (which competitor patterns are worth stealing and which to avoid). Then send a prompt like this:

```
Make what we've done in this task so far into a skill called /heuristic-audit.
```

Review the skill, and save it if Claude hasn't already done so. After that, `/heuristic-audit` runs with your standards. Setting it up takes a few minutes of conversation.